Base64-only image input and tighter request size limits apply on three of the platforms that serve Claude: Amazon Bedrock, Amazon Bedrock (bedrock-runtime), and Claude Models on Google Cloud (Google managed). There, each image must be encoded into the request body. Sending images is still a stable capability on those three, just as it is on Microsoft Foundry, Claude Models on Google Cloud (Anthropic managed), Claude Platform on AWS and the Claude API itself. The feature in question is Claude's vision.